A quality manager at a hospice uploaded a set of report-writing instructions to his Claude account, but they do nothing in Cowork, and the company's catalog of add-ons is missing too. His Claude Enterprise organization has the HIPAA configuration applied, which brings local Claude Code and Cowork sessions under its Business Associate Agreement (BAA) with Anthropic.

One setting named **Skills** controls this. Until an Owner turns it on in the "Policy" tab of **Organization settings > Plugins & skills**, four things stay off: skills that ship with Claude Code, skills in a member's Claude account (uploaded by the member or provided by the organization), the organization plugin marketplace, and Claude's suggestions of skills and plugins. The BAA covers none of them, so protected health information stays out even after **Skills** is on. Claude's suggestions of connectors to add are not available at all under the configuration.